Hana owns the Claude Team account for a translation agency. A contractor delivered a packaged glossary tool for Claude Desktop as a `.dxt` file, and the upload button that a colleague described isn't on her screen.

The tool is a desktop extension, a local MCP server that members install in Claude Desktop. On Team and Enterprise plans the upload has two possible entry points:

1. Go to **Organization settings > Connectors** or **Organization settings > Plugins > Connectors**.
2. If the **Allowed extensions** row has **Upload desktop extension** beside **Add desktop extensions**, select it. Otherwise, select **Add**, then **Custom**, and then **Desktop**.
3. Select the `.mcpb` or `.dxt` file.

Hana takes the second route, and Claude shows **Extension uploaded.** Owners can upload, as can Enterprise members whose custom role sets **Libraries** to **Can manage**.